**Q: We have negotiated pricing, so a deployment's budget cap is measured against our discounted rate, isn't it?**

It isn't. In the Claude API's Managed Agents beta, `max_list_cost` inside the `budget` of `POST /v1/deployments` is the maximum list cost that a session may accrue. List price is used regardless of any negotiated discount. As a result, the cap fires at or before the point where your actual charge reaches that amount, so a discounted account can hit the limit while having been charged less than the figure it set.

The `amount` is a string in cents, so this example sets a limit of $25.00 at list price per session:

```json
{ "type": "limit", "max_list_cost": { "amount": "2500", "currency": "USD" } }
```